Staff at a hotel chain ask an internal assistant about shift swaps, uniforms and holidays. The Ruby service behind it puts the entire employee handbook in front of each question, and that text is identical from one request to the next.

Prompt caching on the Claude API fits this case, since a long block that repeats can be read from a cache. In the Anthropic Ruby SDK the system prompt goes in `system_:` (note the trailing underscore) as an array of text blocks. The cache marker, `cache_control: { type: "ephemeral" }`, belongs on the last block of that array. With only one block, that block carries it.

```ruby
message = client.messages.create(
  model: :"claude-opus-5-6",
  max_tokens: 16000,
  system_: [
    { type: "text", text: long_system_prompt, cache_control: { type: "ephemeral" } }
  ],
  messages: [{ role: "user", content: "Summarize the key points" }]
)
```

Here `long_system_prompt` holds the handbook text.